`LegacyAPIResponse` is a class from the `anthropic` Python SDK 0.x that no longer exists in 1.x. Code refers to it by that name or through `_legacy_response`, in imports and in type annotations, and all of those references must change during the upgrade. Raw-response call sites, which use `with_raw_response`, need review as part of the same work. One search covers both groups:

```bash
rg -n -F -e LegacyAPIResponse -e _legacy_response -e with_raw_response
```